A 409 response on a retried request to add a credential to a Claude Tag Bundle means the credential was stored. That is why the request may be repeated following a timeout or a 5xx error. Storing the credential does not show that the secret works, because it is never tested against the service, and it cannot be read back from any response. These behaviors describe Create Bundle Credential in Anthropic's beta organization API:

```
POST /v1/organizations/claude_tag/bundles/{bundle_id}/credentials
```